**Isn't enterprise search just a regular Claude project with some connectors attached? I could build that myself.**

There are real differences. Enterprise search, on Team and Enterprise plans, has a system prompt that Anthropic manages and optimizes for search, while users customize the system prompt of a standard project. It is automatically provisioned for the organization, whereas standard projects are created by users. Connector setup is a guided onboarding with recommended connectors instead of manual configuration each time. Enterprise search also receives automatic improvements from Anthropic, and a standard project stays static unless someone changes it by hand. A standard project is a general-purpose workspace, and enterprise search is specialized for searching organization knowledge.